**Gateway provider in Claude Desktop on 3P**

The gateway provider is the option that Claude Desktop on 3P uses instead of the Amazon Bedrock provider when an organization already operates an LLM gateway speaking the Anthropic Messages API. The gateway holds the AWS credentials, and the app authenticates only to the gateway. Per-user identity is handled at the gateway too. No per-device prerequisite comes with this choice.